**`estrg_...` IDs and what deleting one removes**

An `estrg_...` ID identifies an External Storage in the Claude Admin API: Anthropic's record of a customer-owned Amazon S3 bucket used with Enterprise Frontier Safeguards (EFS, beta). The record and the bucket are different things. Passing the ID to the Python SDK's `external_storage.delete` deletes the record, and this happens at once when the bucket's status is `pending_configuration` or `available`.

```python
client = anthropic.Anthropic()

deleted = client.beta.organization.external_storage.delete(
    "estrg_01SDCCSbTxrXDpWc1phhtcfK"
)
```